# One Afternoon With a Coding Agent, Turn by Turn

This timeline follows a coding agent on Claude Fable 5.2, a Claude API model with preserved thinking. Its `thinking` blocks remain valid as long as nothing sent earlier is rewritten, so new information is always added at the end.

**Turn 1.** The system prompt contains no date, account line, working directory, feature flags or client version. The agent announces those facts once, in a `role: "system"` message appended after the first user turn. Announcing them in the first user turn would also be acceptable. The user supplies a style guide that they expect Claude to follow, and a file like that may travel in a user message.

**Turn 6.** The agent needs notes saved by earlier sessions and a planning file that several colleagues can edit. The user wouldn't expect Claude to trust either text, so both arrive only inside `tool_result` blocks.

**Turn 11.** Work moves to a new worktree. The turn 1 announcement stays as it was, and a new message placed after the latest user message reports only the difference:

```json
{"role": "system", "content": "Primary working directory: /repo/worktrees/x (was /repo)"}
```

On Claude Fable 5.2 this plain message requires no beta. It carries system-prompt authority, which makes it as strong as rendering the prompt again with the new path, yet the reasoning from turns 1 through 10 survives.

**Turn 12 onward.** The appended message is now part of the record that later thinking blocks are checked against, so the agent saves it with the transcript and replays it unchanged.